The launch-review skill in Anthropic's product-legal plugin (claude-for-legal repository) keeps a source tag on citations that did not come from model knowledge. Tool-retrieved citations keep `[Westlaw]`, `[CourtListener]`, `[regulator site]` or the name of the MCP tool that retrieved them. Web-search citations remain `[web search — verify]`. Citations that the user supplied, in the product requirements document (PRD) or in seed materials, remain `[user provided]`.